Model selection is one of the most direct ways to reduce latency, the time taken to process a prompt and generate output, on the Claude API. Anthropic offers a range of models whose capabilities and performance characteristics differ. A developer considers the specific requirements of the use case and picks the model that best fits them on two counts: speed and output quality.